Late in a deal, a market size estimate gets revised. It appears on the executive summary, the market overview and a projections slide, and the banker who changed it on one slide fears the others still show the old number.

The pitch-deck skill in Anthropic's financial-services GitHub repository, part of the Pitch Agent plugin, addresses this under multi-slide consistency. When the same data appears on several slides, it tells Claude to use identical figures, formatting and terminology everywhere. If a metric is updated on one slide, every occurrence must be updated. During validation, the phase in which each slide is rendered to an image and checked, Claude is to cross-reference the slides to catch mismatches.

For the banker's deck, the new estimate goes on all three slides, written and labeled the same way on each.